Session costs of $0.75 USD, $0.81 USD and $0.95 USD all bought the same result, an average of 14.2 of 20 labels, when Anthropic ran a long triage agent on Claude Sonnet 5 with the 5-minute prompt cache. The $0.81 USD arm stayed at default effort and changed nothing. The other two began at low effort, then moved to the default and added a tool: mid-session for $0.95 USD, or right after the first compaction summarized the context for $0.75 USD. Between those two arms, the timing of cache-breaking changes moved the cost and left accuracy equal.